# Common misconceptions about read access to compliance routes

Four mistaken beliefs can lead to wrong IAM grants on Claude Platform on AWS, where actions carry the prefix `aws-external-anthropic`.

**"The Activity Feed works as soon as the permission is granted."** `ListComplianceActivities` authorizes `GET /v1/compliance/activities`, the Activity Feed of the Compliance API. The feed is an audit log that spans the organization and includes access transparency events. Permission alone is not enough: the route answers with an error until the Compliance API has been set up for the organization.

**"The grant can be narrowed with a workspace ARN."** The action is account-scoped, so a workspace ARN has no effect. The statement uses `Resource: "*"`:

```json
{
  "Effect": "Allow",
  "Action": "aws-external-anthropic:ListComplianceActivities",
  "Resource": "*"
}
```

**"The audit log always needs its own explicit grant."** Any managed policy containing the `List*` wildcard already includes `ListComplianceActivities`. Principals attached to such a policy hold the action without a statement like the one above.

**"Read wildcards cover everything under `/v1/compliance`."** The Safety Cases API lives under `/v1/compliance/review` and lets a team review messages that automated safety monitoring flagged. Its action names start with `Reveal` or `RespondTo`, so `Get*` and `List*` pass over them. This holds in both directions: allowing those wildcards grants no Safety Cases access, and denying them removes none. `AnthropicFullAccess` is the one managed policy that includes the Safety Cases actions.